Mei is a network engineer who wants Claude Desktop to reach a different set of hosts than terminal Claude Code sessions do. Both clients sign in through her company's Claude apps gateway.

By default the gateway derives Claude Desktop's egress allowlist, the hosts it may connect out to, from `sandbox.network.allowedDomains` in the matched policy. For a separate list, Mei sets `coworkEgressAllowedHosts` in the policy's `desktop` block. Her value replaces the derived list rather than adding to it, so it must name every host she wants. This key needs Claude Code v2.1.232 or later on the gateway server.

A wildcard has a side effect. If the allowlist that the gateway serves includes `*` and the gateway doesn't also serve Claude Desktop's `allowedWorkspaceFolders` setting, Claude Desktop doesn't turn on the Bash sandbox in the Code tab.